**Q: Breezing connector tool names for calculations and reports?**

The Breezing connector, which links Claude to Breezing's crypto accounting software, includes six tools in this area. Three concern balances and calculations: `balances_calculate`, `balances_get` and `ngl_calculate`. The other three share the `reports_create_` prefix: `reports_create_account`, `reports_create_explorer_balances` and `reports_create_token`. They sit alongside the capabilities described in Breezing's Claude marketplace listing, which says that Claude can list balances, start balance and net gain or loss calculations, and generate token and account reports.